Turning off the Security posture page, found in claude.ai Organization settings, affects the Compliance API as well as the page. For as long as the page is off for an organization, the Security posture results endpoint returns 404 for that organization. Using a key that belongs to the parent organization does not get around this, since that key receives the same 404. The 404 from this cause lasts until the page is turned on.